Before starting on a research assistant, Ines sketches a loop that sends a prompt, parses function calls, runs them and repeats. She expects to extend that loop again for delegation and for memory.

With the Claude Agent SDK she doesn't need to write an agentic loop. The guided demo in Anthropic's Agent SDK workshop shows this in Python by running one task, a company briefing, four times. It starts as basic chat and then layers on SDK primitives, each adding a distinct capability. Tools let the agent search data sources. Sub-agents, workers with their own isolated context, take over research and fact-checking. Hooks, callbacks fired automatically on lifecycle events, combine with a persistence tool to give memory across sessions.

Ines flips one switch in `config.py` at a time and re-runs `./workshop demo` from the repo root:

```python
ENABLE_TOOLS = True
ENABLE_SUBAGENTS = True
ENABLE_MEMORY = True
```